Before writing any code, a developer at a chain of fitness studios wants to know how long her checker may think about a staff prompt, a tool call or an uploaded spreadsheet. She has penciled in one number for all three.

With Inference hooks for Claude Enterprise, where Anthropic calls her AI security server and waits for an allow or deny verdict, there are two numbers, and the administrator sets them:

| Setting | Applies to | Range | Default |
| --- | --- | --- | --- |
| Verdict timeout | Prompts and tool call frames | 1 to 10,000ms | 5,000ms |
| **File verdict timeout (ms)** | File frames | 1 to 10,000ms | 10,000ms |

On defaults, a tool call check gets 5,000ms, the same as a prompt, and the spreadsheet gets 10,000ms. She should ask the administrator for the configured values, since either may differ from its default.